**Q: STEP file only, no drawing, no CAD. Which geometry estimate fields change in claude-for-manufacturing?**

That case is path C1 of the claude-for-manufacturing plugin's geometry estimate contract, which covers a STEP or other 3D file arriving without a drawing. When the STEP is read without CAD, four values reflect it. `drawing_revision_priced_to` is null because there is no drawing. `origin` is `customer_step`, and `cad_backend` is `none`. The `document_integrity.result` is `not_applicable`, with a detail saying the file was read as text without CAD and is unverified.

```yaml
geometry_path: C1
drawing_revision_priced_to: null
model: { origin: customer_step, cad_backend: none, document_integrity: { result: not_applicable, detail: "STEP read as text without CAD (unverified)" } }
```